**Q: My Zoom Meeting SDK app just says "join failed." Where do I even start looking?**

Look first at the signature and at the values passed alongside it. The Zoom plugin, a partner-built Claude plugin in the GitHub repository anthropics/knowledge-work-plugins for planning, building and debugging Zoom integrations, ships a "Meeting SDK Signature Playbook" inside its meeting-sdk skill. That playbook's opening claim is that most "join failed" issues reduce to signature generation or mismatched inputs. The inputs it covers include the meeting number, the `role` value, the token timestamps, the SDK Secret and, on Web Client View, the passcode key. It says "most", so other causes remain possible, but those are the first suspects.